An `otel-rt-logs` stream that exists in CloudWatch but holds no entries was the symptom of an unresolved logging problem in an AWS Bedrock AgentCore deployment. The stream's existence proved that the ADOT sidecar had started, yet messages from Python's `logger.info()` in the container might still be missing. Correcting the `-DEFAULT` suffix on the log group and repairing IAM permissions did not guarantee delivery. This finding is recorded in LEARNINGS.md of anthropics/riv2025-long-horizon-coding-agent-demo, the archived repository Anthropic built for its AWS re:Invent 2025 demo.